**Q: I'm new to Morningstar data and I never know the official name of the field I want. A colleague said Claude's Morningstar plugin can look those names up for me. Is that true?**

Your colleague is right. The Morningstar plugin for Claude includes a skill called `datapoint-finder`, and its job is to find official Morningstar datapoint names. A datapoint is a named item of data, such as the one for a fund's expense ratio. The skill works from topic-organized buckets, meaning the names are grouped by subject. It is meant for cases where a user asks to find, browse or name a datapoint. The plugin's marketplace listing gives this example request: "what's the datapoint for expense ratio".